A sustaining engineer has inherited an old production model and wants a batch of alternatives built from it. He is not sure its dimensions actually control the geometry when they are changed.

The variant manifest contract in Anthropic's claude-for-manufacturing plugin treats this doubt seriously. It names a real production model not being properly parametric as the single biggest practical risk in `design-space-explore`, the skill that generates design variants. For that reason the parametric check must run before generation, not after.

The outcome goes in `parametric_check`, an optional object in the manifest's header with four fields: `ran`, `driving_parameters`, `requested_not_driving` and `external_references_present`.

```yaml
parametric_check:
  ran: true
  driving_parameters: ["wall_thickness", "rib_count", "fillet_radius"]
  requested_not_driving: ["hole_pattern"]
  external_references_present: true
```

In this example from the contract, three parameters drive the model, and one that was requested does not.